**From a forum thread: My config file stores model names like `claude-sonnet-5-6` for the Claude API. Do I need a translation table that adds a prefix or an `@` and a date for Claude Models on Google Cloud (Anthropic managed)?**

Skip the table. Claude Models on Google Cloud (Anthropic managed), the Anthropic-operated Claude API reached through a Google Cloud project, takes the same model IDs as the Claude API. `claude-sonnet-5-6` goes in exactly as you have it, and so does `claude-opus-5-6`. Nothing is put in front of the ID, and there is no `@` separator followed by a date. Your config values can be shared between the two. Matching IDs don't guarantee matching features, though, since availability on this platform is determined feature by feature.